# How Claude Code settles a subagent's permission mode

A subagent in Claude Code is a specialized assistant that works in its own context window. A custom subagent is defined by a file with YAML frontmatter, and the `permissionMode` field in that frontmatter names the permission mode it should run in. The field takes the modes' config values: `default`, `acceptEdits`, `auto`, `dontAsk`, `bypassPermissions` and `plan`. Manual mode is written as `default`, and `manual` is accepted as an alias for it. A subagent with no `permissionMode` inherits the mode of the main conversation.

Setting the field does not guarantee the result, because the main conversation's mode determines whether the value counts. There are three cases.

**The main conversation is in `bypassPermissions`, `acceptEdits` or auto mode.** The subagent takes on that same mode, and Claude Code disregards the frontmatter value. A prompt can still appear under `bypassPermissions` when the tool call is one of the actions that no mode auto-approves.

**The main conversation is in `plan` mode.** The subagent remains in plan mode whatever the field says. The exception is a subagent running as an agent team teammate, which follows the agent teams rules. One value still has an effect here: with `dontAsk`, the subagent shows no prompts, and an action that plan mode would have asked you to approve is denied.

**The main conversation is in `default` or `dontAsk` mode.** The subagent runs in the mode you set. In some cases it keeps the main conversation's mode instead. One is a value of `bypassPermissions`, an exception that requires Claude Code v2.1.267 or later. Another is a value of `auto` when auto mode isn't available to the subagent, for instance because a settings file sets `disableAutoMode` or because the subagent's model lacks auto mode support.